**`autoUpdate` for Claude Code plugin marketplaces**

`autoUpdate` is the setting an admin places in managed settings to turn on auto-update for a Claude Code plugin marketplace. The other way to enable it is per person: a user opens `/plugin` and switches it on under **Marketplaces**. The marketplace owner has neither power through the catalog, because `marketplace.json` includes no field that enables auto-update on users' behalf.